Storing a reply mode on a Claude Tag channel is a one-way step: it may later be switched to another mode, yet it cannot be cleared. Before anything is stored, Claude takes part in the channel according to the mode picked in Slack, falling back to `automatic` when Slack has no choice. That unstored state shows up as null in the `reply_mode` attribute, as documented for the Anthropic Terraform provider's `anthropic_beta_claude_tag_slack_workspaces` data source.